**Nested `.claude/skills` directories**

Nested `.claude/skills` directories became a place from which Claude Code discovers skills automatically, starting with version 2.1.6. The discovery has a condition attached: it happens when working with files in subdirectories. Under that condition, skills stored in those nested directories are found by Claude Code automatically.

```text
.claude/skills
```